A seller may wonder whether a piece of fan art, a quote or a design can be sold on Etsy. Ahead of listing, Claude can check that print on demand design or quote for five kinds of content: brands, characters, song lyrics, teams and famous people. The skill that does this is `check-design-rights`, part of the plugin Print on Demand Listings for Etsy.